**What is the "From the … plugin" label around my mod's output in VS Code?**

*In the Claude Code VS Code extension, everything my mod shows has a frame and a caption with my plugin's name. I never wrote code for that. Did I break something?*

Nothing is broken, and your code didn't add it. The extension's chat panel puts a frame around whatever a mod draws or rewrites, and labels it with the name of the plugin. A mod is a plugin with a manifest, so the caption identifies which mod is behind the content.

For a plugin named `token-chart`, the labels read like "From the token-chart plugin" or "Edited by the token-chart plugin". Expect the frame and label when you check how a mod built for the terminal looks in the panel.